The Cowork capability still matters after a Claude Enterprise organization moves to Chat and Cowork unified, the new unified Claude experience. Earlier Cowork tasks that ran on members' computers depend on it, so admins should keep Cowork on for both the organization and those members' roles while the tasks are still needed. Cowork in the cloud isn't needed for them. If Cowork is off for a member's role or for the organization, those tasks open read-only, and scheduled tasks on that member's computer stop.